**Need a copy of a Claude Team invoice for expenses. Steps?**

An organization owner can download any Claude Team plan invoice in four steps:

1. Find the Invoices section.
2. Click the "View" button next to the invoice you need.
3. Switch to the new Stripe tab that opens.
4. Click "Download invoice."

The download button is in the Stripe tab, so look there after clicking "View". If you aren't an organization owner, ask one to fetch it, or check with whoever receives mail at your organization's billing email address, since every invoice is also emailed there automatically.